Hook examples for Claude Code plugins can be seen in the security-guidance plugin in the marketplace, and the official documentation on hooks is at https://docs.claude.com/en/docs/claude-code/hooks. Both pointers appear among the external resources named by the hook-development skill, which is part of the plugin-dev toolkit in Anthropic's claude-plugins-official GitHub repository.